**Why should a pending review hold up a storage migration?**

*I own infrastructure, and another team handles Safety Cases. They asked me to postpone removing a workspace's bucket until their cases finish. Is that dependency real?*

They're right. When your team reviews Safety Cases in a customer-owned bucket under Enterprise Frontier Safeguards (EFS, in beta), it responds by creating a file in that bucket, such as `<organization ID>/review-responses/<case_id>.json`. Change or remove the workspace's bucket first, and Anthropic might not read that response file.

Two things have to happen before your work begins. The reviewers respond to every open Safety Case on the workspace, and then everyone waits until those cases close. Writing the response isn't the finish line. The rule covers swapping to another bucket just as much as removing the bucket.